**Mailing address for sending Anthropic a copyright notice about a Claude user?**

Send a mailed notice of alleged copyright infringement to Anthropic's copyright agent at this address:

```
Anthropic PBC
548 Market Street
PMB 90375
San Francisco, CA 94104-5401
Attn: Legal / Copyright Agent
Phone: (415) 326-6303
```

Include the PMB 90375 line and the "Attn: Legal / Copyright Agent" line as shown. The phone number, (415) 326-6303, is listed with the address, but the two ways to submit a notice are mail and the form linked from the Anthropic Privacy Center article on reporting copyright infringement.